**Your app already has a tool called `browser`**

An application that defined its own `browser` tool earlier and now adds Anthropic's browser use tool has a conflict: the Claude API doesn't allow both in one request, nor does it allow the toolset to be declared twice. Two other leftovers from an existing setup fail as well. One is forcing a call through a `tool_choice` of type `tool` aimed at `browser` or one of its member tools. The other is the `fine-grained-tool-streaming-2025-05-14` beta header. With `browser_toolset_20260801` in `tools`, any of these combinations is answered with `invalid_request_error`.